**Handoff note: taking over the project tags client**

You're inheriting the code that calls the Claude Enterprise project tag endpoints (beta) in the Admin API. These endpoints put labels such as `cost_code` `CC-4410` on claude.ai projects, and reports group usage and cost by them.

**The job's order of operations.** For each project, the code looks up the tag key (the category), adds the value when that tag key needs it, finds the project's ID, and sets the tag last. Reports then count the project's usage under that value.

**Start reading at the lookup.** It uses the Python SDK, and the Enterprise Admin API key comes from the `ANTHROPIC_API_KEY` environment variable:

```python
import anthropic

client = anthropic.Anthropic()

for tag_key in client.beta.organization.apps.project_tag_keys.list():
    print(f"{tag_key.key}: {tag_key.id}")
```

Expect the organization's active tag keys, most recently created first. A response carries up to 20 of them unless you ask for more.

**You won't find the beta name in the code.** These endpoints need `ce-project-tags-2026-10-09` in the beta header on every request, and the SDK sends it. The `ant` CLI does too. Use the latest version of whichever you run. If you rewrite any call as plain HTTP, sending that header value becomes your responsibility on each request.

**Scopes follow the HTTP method.** `read:project_tags` authorizes `GET` requests and `write:project_tags` authorizes `POST` requests. When you ask for a replacement Admin API key, list every scope you need in the request, because scopes can't be added to a key once it exists.